Files from a quality test of a Claude-powered theatre box-office chatbot ended up in several places: a script in one folder, sample questions in another, scoring logic in a third. The developer wants a checklist of what to save so that a colleague can repeat the test.

For an eval made with the claude-api skill's `/claude-api build-eval` command, the recommended commit has four parts:

1. The runner, which runs the app against each input.
2. The inputs, which are the example cases.
3. The grader, which scores each output.
4. The `.claude/hillclimb/<flow>/` directory, minus its `traces/` folder of transcripts.

The alternative, "Commit the eval and transcripts", contains those same four parts and adds `traces/`. That larger commit pays off only if the transcripts are evidence wanted in the repo. For the recommended version, `.gitignore` gets `**/traces/`, `report.html`, `state.json` and `trajectory/`.